With ninety support conversations saved, the maker of a 3D-printer troubleshooting agent is tempted to hand all of them to Claude at once and have the agent's notes rewritten. He has never seen what such a rewrite looks like.

Dreams in Claude Managed Agents (research preview) fit the task: a dream takes a memory store and 1 to 100 sessions and writes a new, reorganized store. More and longer sessions raise the cost roughly linearly, so the recommended approach is a small batch first. In Python:

```python
dream = client.beta.dreams.create(
    inputs=[
        {"type": "memory_store", "memory_store_id": store_id},
        {"type": "sessions", "session_ids": [session_a, session_b]},
    ],
    model="claude-sonnet-5-6",
    instructions="Focus on recurring fixes; ignore one-off notes.",
)
```

He reviews the output store, which leaves his input store unmodified, and scales up once the curation quality satisfies him.